**Accepted risk: the terms used in refusals**

An accepted risk on an automatic control or an information-only control changes the vocabulary of the comment-related refusal messages on claude.ai's Security posture page. Two substitutions apply: "attestation" becomes "accepted risk," and "comment" becomes "reason." These are the same two messages, the one about text that the page no longer shows for the organization and the one about text that couldn't be loaded, expressed in different words.